**Which effort values make Claude Opus 4.8 reach for tools the most? I keep hearing "turn effort up", but nobody says how far. It's a coding agent.**

The two levels to know are `high` and `xhigh`. In agentic search and in coding, Claude Opus 4.8 shows substantially more tool usage at those settings of the effort parameter, which tunes intelligence against token spend. This matters because the model otherwise tends to favor reasoning over calling tools. For a coding agent, `xhigh` is also the recommended starting level and the best setting for most coding and agentic use cases. If you run at `xhigh`, set a large max output token budget, starting at 64k tokens, so the model has room for its tool calls.